Keith Aziz is a cloud administrator whose company uses Claude Platform on AWS. A teammate sent him a command for removing an agent's saved note, but it points at `api.anthropic.com` with a bearer key, while Keith has AWS credentials.

The beta Delete a Memory endpoint has its own form on Claude Platform on AWS, with a regional host and AWS SigV4 signing:

```bash
curl https://aws-external-anthropic.$AWS_REGION.api.aws/v1/memory_stores/$MEMORY_STORE_ID/memories/$MEMORY_ID \
    -X DELETE \
    -H 'anthropic-version: 2026-10-21' \
    -H 'anthropic-beta: agent-memory-2026-07-22' \
    --aws-sigv4 "aws:amz:$AWS_REGION:aws-external-anthropic" \
    --user "$AWS_ACCESS_KEY_ID:$AWS_SECRET_ACCESS_KEY" \
    -H "x-amz-security-token: $AWS_SESSION_TOKEN" \
    -H "anthropic-workspace-id: $ANTHROPIC_AWS_WORKSPACE_ID"
```

The region appears in both the hostname and the signing string. The access key and secret go in `--user`, the session token goes in `x-amz-security-token`, and the workspace ID goes in `anthropic-workspace-id`. The path after the host names the memory store (`memstore_...`) and the memory (`mem_...`).